**When Claude runs JavaScript in a page, should I expect a `return` statement? What do I send back?**

Expect an expression. The `javascript_exec` member of the browser use tool (`browser_toolset_20260801`) receives code in its `text` input, and Claude writes that code as an expression, without `return`. Your application runs it in the page's context and sends back the value of the last expression as text.

For example, to read a page's title, the input would look like this:

```json
{ "text": "document.title" }
```

The result is the title as text. The member also accepts an optional `tab_id`. It is disabled by default and is turned on with `"configs": {"javascript_exec": {"enabled": true}}`.